# How to Order the Setup, Join and Exit Work in a Zoom Video SDK iOS App

These steps follow the iOS lifecycle guide in the Video SDK skill of the Zoom plugin, a partner-built Claude plugin in Anthropic's knowledge-work-plugins GitHub repository. They cover what the guide has an app do before a session, how the app enters one, where it gets its picture of the session, and what it does on leaving.

**Fetch the token first.** The guide's sequence opens with the app asking its backend for a token. SDK initialization comes after this request.

**Initialize, then attach delegates.** Set up the Video SDK and register the app's delegates, the objects that receive the SDK's callbacks. Both tasks belong before the join.

**Join with two names.** Provide a session name (the guide writes "session name/topic") together with a display name.

**Let callbacks drive what the app shows.** While the session runs, the SDK reports on participants and media through callbacks. The guide's instruction is: "Handle participant and media callbacks as the source of truth." Remote state, the state of the other participants and their media, is rendered from those events.

**Release what the session used.** On exit, the guide calls for cleaning up two things: the delegates and the session resources.

Delegates appear at both ends of this procedure. They are attached alongside SDK initialization, before the app joins, and they are cleaned up together with session resources when the app leaves the Zoom Video SDK session.